**When the useful perspectives are unknown in advance**

A developer who wants several takes on one task from Claude traditionally has two routes. One is to write and send prompts manually, again and again. The other is hardcoded parallelization, where a fixed list of variations is generated with no regard for context. Neither route picks the perspectives that matter most for the case at hand when those cannot be predicted. The Claude Cookbook's answer is the orchestrator-workers pattern, where a central LLM selects the subtasks and worker LLMs carry them out.